**Q: Deleting an app through the Zoom Marketplace API presumably takes some kind of delete scope, yes?**

It takes write scopes. In the granular OAuth scopes reference of the Zoom plugin from Anthropic's knowledge-work-plugins repository, the Marketplace App endpoint "Deletes an app" is listed with `marketplace:write:app` or `marketplace:write:app:admin`, not with a delete scope. The same family covers two more endpoints. Creating apps is listed with three forms: `marketplace:write:app`, `marketplace:write:app:admin` and `marketplace:write:app:master`. Enabling or disabling a user's app subscription is listed with `marketplace:write:app:admin` alone. Of these three endpoints, only app creation shows the `:master` form.